Outbound traffic from a sports league's MCP tunnel is restricted, because the team turned on the Helm chart's egress policy. Their fixtures and referee-assignment MCP servers run as pods in the release's namespace. Now a developer is adding a route to the league's OAuth authorization server so that Claude Enterprise members can sign in.

With the egress policy on, the route alone isn't enough. The authorization server also has to be added to `networkPolicy.egress.mcpServers`, which is a top-level chart value, not one under `gateway.config`.

The league's list is currently empty, and that matters. An empty list leaves in place the default rule that allows all pods in the release's namespace, and the first entry ends that rule. The developer therefore adds the fixtures and referee-assignment servers together with the authorization server, then applies the change to the running tunnel stack.